ISSUES.md, the list of NVIDIA OpenShell problems in Anthropic's claude-quickstarts openshell-policy project, offered OpenShell's maintainers two acceptable fixes for how denied connections behaved on version 0.1.2. One was to deliver the structured answer that the logging docs describe, an HTTP error with a JSON body. The other was to change the docs to say that, in the docker driver's transparent mode, a denial is a refused connection and its reason is available only from `policy.local` (`/v1/denials`).